**Design note: how parallel workers communicate in Claude Code**

When choosing a parallel approach in Claude Code, three things matter: who coordinates the work, whether the workers must talk to each other, and whether they edit the same files. The coordinator is Claude within one conversation for subagents, you for agent view, Claude supervising a group for agent teams, and a script for dynamic workflows. This note covers the second question.

**Default reporting paths.** A subagent, a delegated worker inside one session, reports back to the conversation that spawned it. Sessions in agent view, the research-preview screen for background sessions, report results only to you.

**Direct messaging in a team.** Teammates in an agent team message each other directly. When they have the Task tools, they also share a task list. Two cautions apply: agent teams are experimental and disabled by default, and they don't place teammates in separate worktrees (separate git checkouts), so each teammate should own a different set of files.

**Messaging between your own sessions.** Cross-session messaging lets Claude list and message your other Claude Code sessions, whether they are on this machine, on another machine, or in the cloud. Sessions you run yourself can pass findings and status this way, and that includes sessions dispatched from agent view. The feature supports parallel work but doesn't run agents.

**Other tools.** The workers in all five approaches (subagents, agent view, agent teams, dynamic workflows, and projects) are Claude sessions. A design that involves a different tool should expose that tool to Claude as an MCP server.